**`attribution.sessionUrl`**

`attribution.sessionUrl` is the Claude Code setting that turns off the session trailer instruction. In a cloud session, Claude Code instructs Claude to add a git trailer of this form to commits:

```text
Claude-Session: <url>
```

Setting `attribution.sessionUrl` to `false` removes that instruction. The value has to be placed in a settings file that the cloud session reads.